**I run many agent sessions. How do I see only one session's files?**

*Dozens of Claude Managed Agents sessions a day here, and I'd like the Files API to return just the files belonging to a given run.*

Filter the list call with `scope_id`. In REST it is the query parameter `?scope_id=<session_id>`, and in the TypeScript SDK it is a field on the list call:

```ts
client.beta.files.list({
  scope_id: session.id,
  betas: ["managed-agents-2026-04-01"],
})
```

The value has to be the session ID exactly as `sessions.create()` returned it, for example `sesn_011CZx...`. The API validates the prefix, so don't trim or reformat the ID. Filtering this way also requires the `managed-agents-2026-04-01` beta header shown above, and the SDK types the parameter from `@anthropic-ai/sdk` 0.88.0 and Python `anthropic` 0.92.0.